**Option 2: `Queue` in the web scraper review**

`Queue`, imported from Python's `queue` module, is the thread-safe collection behind Option 2 of the web scraper review in the Claude Cookbook memory tool tutorial (May 22, 2025). Claude Sonnet 4.6 (`claude-sonnet-4-6`) makes both result holders `Queue()` objects, adds items through `.put()`, and converts the results to a list on return. Its recommended fix is a different option, which gathers results in the main thread.

```python
from queue import Queue

# in __init__
self.results = Queue()
self.failed_urls = Queue()

# in scrape_urls()
if "error" in result:
    self.failed_urls.put(result["url"])
else:
    self.results.put(result)

return list(self.results.queue)
```